Olu, a backend developer, starts `claude` after signing in to his company's organization and meets a screen about an address he doesn't recognize. He declines, Claude Code exits, and the same screen returns on his next start.

This screen is **Managed settings require approval**. When an organization manages Claude Code from the Enterprise Admin Console, an interactive terminal session asks the developer to approve some of the settings before using them, such as the gateway's address or the provider's base URL. Declining makes Claude Code exit and ask again at the next start. To approve, Olu selects **Yes, I trust these settings**.

His teammate, who works only in VS Code, never saw the question. The VS Code extension doesn't ask, and neither does `claude -p`. Both use the organization's settings immediately.